**Q: The forward proxy is configured for our MCP tunnel in Claude Enterprise. Do I start the whole setup guide over now?**

That depends on the state of the install. Read these cases in order and take the first that fits:

1. **Setup failed:** run setup again.
2. **New install begun with the steps to add a cluster or add a host:** resume those steps where you stopped.
3. **Any other new install:** follow the Helm or Docker Compose setup from the beginning, or from where you stopped if you already began. That setup covers the rest, including revoking any setup token.
4. **Stack already running:** apply the change.

Cases 1 and 4 have follow-up work in the forward proxy procedure: revoking any setup token and checking that the tunnel client uses the forward proxy.